HTTP 403 is the response when a caller tries to set a default installation setting on a plugin marketplace that is a member's personal one. Personal marketplaces are outside the reach of this operation, which handles only the organization's own marketplaces. The operation in question is Update Plugin Marketplace, the `POST /v1/organizations/plugin_marketplaces/{marketplace_id}` endpoint in the Plugins API that the Claude API offers to Claude Enterprise organizations.